Before an organization can manage member spend limits by API, its Primary Owner creates an Admin API key with the spend limits scopes. Availability is tied to account type: the API is offered to Claude Enterprise organizations. That scoped key is the credential for the spend limits features of the Claude Enterprise Admin API.